Two offices ask Omar, a systems administrator at a bank's software arm, for different fixes to local Code tab sessions in Claude Desktop. One office is happy with the proxy that Desktop passes along but needs a few hosts to skip it. The other needs sessions to use a different proxy server altogether.

Both are solved in the `env` block of Claude Code's managed settings, with Claude Desktop v1.44121.0 or later, by deploying one of two sets of variables:

- To bypass Desktop's proxy for some hosts, deploy `NO_PROXY` alone.
- To change the proxy address, deploy `HTTPS_PROXY`, `HTTP_PROXY`, and `NO_PROXY` together.

On computers without Claude Code managed settings so far, Omar also sets `parentSettingsBehavior` to `"merge"` so Desktop's policy still applies. On Windows, creating the managed settings file removes WSL sessions until he allows them.